Subagents in Claude Code, the specialized assistants that work on delegated tasks in their own context windows, suit two jobs: keeping a large exploration out of your primary context, and running research in parallel. A subagent has a boundary, though. It remains inside the session that spawned it. If findings need to move from one session to a separate session, cross-session messaging is the feature to use.